Some Claude functionality is usable before it joins the standard API, provided the request opts in. Keep-tail compaction illustrates this: an application that wants older turns summarized and recent turns resent verbatim has to include `compact-2026-09-04` with its Messages API requests, and it has to use one of the select supported models. Values like that one are called beta headers, and their purpose is early access to experimental features and to new model capabilities.